# Code review: a curl lookup for a Claude Tag Bundle Target

A teammate submitted this call to the beta Get Bundle Target endpoint of the Claude API. The goal is to retrieve the Bundle Target, that is, the attachment between a Claude Tag Bundle and a Slack channel.

```bash
curl https://api.anthropic.com/v1/organizations/claude_tag/bundles/$BUNDLE_ID/targets/$SLACK_CHANNEL_ID \
    -H "Authorization: Bearer $ANTHROPIC_API_KEY"
```

**Blocking: wrong identifier in the last path segment.** The script passes the Slack channel's identifier as `target_id`. That parameter takes the Bundle Target's own identifier, a string beginning with `btgt_`, and it is never a channel or workspace identifier. Swap in a variable that holds the `btgt_` value.

**Check: `BUNDLE_ID`.** The `bundle_id` segment is a string containing the Bundle's identifier. Confirm that the variable's value starts with `capp_`.

**Non-blocking: headers.** Neither `anthropic-version` (a string) nor `anthropic-beta` (an array of AnthropicBeta) is sent. Both are optional on this endpoint. Anthropic's example call includes them, as `2026-10-21` and `experimental-claude-tag-2026-10-21`, and the revision below matches it.

**Fine as written: authentication.** Passing the API key as a Bearer token in `Authorization` agrees with Anthropic's example.

**Suggestion: error handling.** If the surrounding script logs failures, have it record `error.details.error_code` from the response body. That field carries the endpoint's specific codes, `api_key_scope_missing` being one.

Revised call:

```bash
curl https://api.anthropic.com/v1/organizations/claude_tag/bundles/$BUNDLE_ID/targets/$TARGET_ID \
    -H 'anthropic-version: 2026-10-21' \
    -H 'anthropic-beta: experimental-claude-tag-2026-10-21' \
    -H "Authorization: Bearer $ANTHROPIC_API_KEY"
```